**I saved my workspace with our bucket in the Claude Console. How can I tell it really worked?**

Look at who reviews cases. Saving a workspace with Enterprise Frontier Safeguards (beta) and a customer-owned bucket turns Anthropic Human Review off, and that change can take up to 2 hours. To verify it, go to the Workspaces page, open the workspace's side panel, and check that **Case review by** reads **My organization**.

If it shows anything else, open the workspace on the Data retention page and click **Save** once more, even without editing anything. When you can't save again, or the field still doesn't read **My organization**, contact your Anthropic account team before you send real traffic to that workspace.